A programmer working on a contest sequence problem wants the assistant to just run a script and print a few hundred terms, but each term is vastly larger than the one before. The tool policy of the math-olympiad skill, in Anthropic's anthropics/claude-plugins-official repository, explains why that will not happen by default. In the tight-budget workflow, solver and verifier agents use thinking only, on the principle that "Competition math is reasoning." Computation is reserved for what the skill calls deep mode, and even there it is bounded. The skill's example matches the programmer's case: a recurrence that is doubly-exponential can't be computed past about n~30. Its instruction for such a sequence is to work mod 2^m instead of calculating the full values.